Documents with intricate cross-references, or with sections that depend on one another, gain the most from having Claude write context for each chunk before it is stored for search. The more complex the document, the more valuable that added context becomes, whereas a simple document may show no dramatic improvement. This is the expected pattern of benefit for contextual retrieval, the retrieval-augmented generation (RAG) technique covered in the Claude Academy course "Claude with Amazon Bedrock".